The approval page on `auth.claude.com`, where customers approve an app for Linked billing (a beta feature of the Claude API), uses the Claude account that is signed in to the browser. An existing sign-in doesn't always carry the person straight through, though. The page can ask someone who is already signed in to a Claude account to sign in again.